Where an MCP server from the Claude Desktop chat app runs depends on the kind of Code tab session. With SSH, most such servers start on the remote machine. Under WSL they run on Windows, and they load only when the session doesn't lack connectors. A local Claude Code session in Desktop gets them in addition to whatever `.mcp.json` and `~/.claude.json` define. The file that all of these chat app servers come from is `claude_desktop_config.json`.